An organization that routes Claude for M365 through its own Vertex AI, Bedrock, Azure, or gateway endpoint will find neither an account ID nor an email address on the Office add-in's requests for model responses. What those third-party platform requests do carry is the add-in's name, a random device identifier, and a session ID, which equals the conversation's ID when the request is a chat message. Users signed in with a Claude account send the same three values plus their account ID. Together these values are the identifiers on model requests.